**New to Enterprise Frontier Safeguards here. Are Transcripts only written for requests that get flagged? I'm deciding how open to make the bucket.**

Don't assume that. Transcripts in Enterprise Frontier Safeguards (EFS, in beta) are copies of your prompts and responses, and Anthropic writes them in a form your team can read. They might include requests that never lead to a Safety Case, which is a record of identifiers and details such as policy categories and any enforcement action taken.

Since readable prompts and responses from those requests can land in your customer-owned bucket too, plan who is allowed to read that bucket.